**Q: I thought Claude Code's cloud scheduled tasks could only touch repositories. Is there any way to bring in Slack or Linear?**

They aren't limited to repositories. MCP connectors connect Claude Code to external services such as Slack, Linear, and Google Drive, and a set of connectors is part of what a cloud scheduled task saves. The task (formerly called a routine) packages three things once and runs them automatically: a prompt, one or more repositories, and the connectors. To review a task's connectors later, open the menu next to its name on the detail page and select **Edit**. Cloud scheduled tasks in Claude Code are in research preview and are available on Pro, Max, Ultra, Team, and Enterprise plans.